**When should the app resend everything?**

Sailors query a passage-planning assistant over a patchy satellite link, so the app sends only new messages and lets the server hold the history. Its developer has a function that re-uploads the whole chat and needs to know which failures should trigger it.

With message threads (beta on the Claude API, header `message-threads-2026-08-12`), that function is a replay: a new request with the full conversation, the new messages, `system`, `tools`, and `"thread": {"type": "create"}`. Three error codes call for it:

- `thread_not_found` (404): the API can't continue the thread, so replay.
- `thread_continue_in_flight` (400): another continue from the same response `id` is running. Replay, or wait and continue from that request's response `id`.
- `thread_already_continued` (400): replay if the boat never received the response that continued this `id`. Otherwise, continue from the latest response `id`.